**Why do I get two ResultMessages when my Python Agent SDK query launches a workflow? Is the first one a bug?**

It is expected. A Claude Code dynamic workflow is a JavaScript orchestration script that Claude writes and the Workflow tool runs in the background. Launching it is one turn and finishing it is another, and the `query()` stream in the Python Claude Agent SDK yields a `ResultMessage` for each turn. The first belongs to the launch turn. The last arrives after the workflow completes and carries the final result. Overwrite your stored values on every `ResultMessage`, then report once after the loop ends:

```python
info = {"result": None, "cost_usd": None}
async for msg in query(prompt=prompt, options=options):
    if isinstance(msg, ResultMessage):
        info["result"] = msg.result
        info["cost_usd"] = msg.total_cost_usd
print(info["result"])
```

Check `cost_usd` for `None` before formatting it.